The Synthflow connector can run simulations of the AI voice agents in a user's Synthflow workspace, according to its Claude marketplace listing. Its simulation tools include five that work with simulation cases and simulation suites:

```
create_simulation_case
create_simulation_suite
execute_simulation_suite
delete_simulation_case
delete_simulation_suite
```

Cases and suites each have a create tool and a delete tool, and `execute_simulation_suite` is the one named for running a suite.